# Cutover runbook: moving a thinking-off agent to Claude Sonnet 5.5

This runbook is for a Claude API integration that uses tools and runs with thinking off today.

**Step 1: change the thinking setting.** Send the value below. It is the lowest thinking setting that Claude Sonnet 5.5 has, and it runs the model without up-front thinking.

```json
"thinking": {"type": "between_tools"}
```

**Step 2: pin the effort level.** Effort controls how much the model thinks. Choose `high` or lower, because pairing `between_tools` with `xhigh` or `max` returns a 400 error. Hold that level for the whole conversation: a per-message `output_config.effort` (a beta feature) that differs from the level in effect also returns a 400 error. A route that must vary effort by turn needs adaptive thinking.

**Step 3: clean the prompts.** Delete every instruction that tells the model not to think. With such wording, Claude Sonnet 5.5 is more likely to write internal XML tags in its visible output.

**Step 4: branch on block type.** The first content block is not always text. Under `between_tools`, a response can open with a progress-update `thinking` block.

**Step 5: keep the history intact.** Notes that the model writes between tool calls arrive as `thinking` blocks once they exceed a sentence or two, and each block holds a summary. Return them unchanged along with the rest of the assistant turn. The model then gets its full note back, not the summary.

**Step 6: move tool-free reasoning calls elsewhere.** When a request has no tools, `between_tools` makes Claude Sonnet 5.5 answer without thinking first. Send tasks that need a few steps of working out with adaptive thinking instead.